**We run a Zoom Video SDK web client alongside a Linux native client, and command channel messages between the two sometimes don't show up. I suspect differing SDK versions or timing. Is that plausible, and what's the workaround?**

Your suspicion matches the documented cause. The Zoom plugin's Video SDK Web command channel guide, published in Anthropic's knowledge-work-plugins repository, attributes cross-SDK messages that fail to arrive to a version mismatch or to timing issues between different SDK platforms. The fix it recommends is a server-side polling fallback, in which the client periodically asks your own server whether the data is ready instead of depending only on the channel. That same guide rates the command channel's reliability as best effort, meaning that delivery is not guaranteed.